Lucía, a developer advocate, wants to rehearse listing a server publicly before she demonstrates it at a meetup, but she has no TypeScript MCP server of her own yet. Writing one just for the rehearsal is unnecessary. The `modelcontextprotocol/quickstart-resources` repository contains a sample, `weather-server-typescript`, that she can copy to practice publishing to the MCP Registry, which is currently in preview:

```bash
git clone --depth 1 https://github.com/modelcontextprotocol/quickstart-resources.git
cp -r quickstart-resources/weather-server-typescript .
rm -rf quickstart-resources
cd weather-server-typescript
```

These commands make a shallow clone, copy out the one sample folder, delete the rest of the clone and move into the sample. Lucía's next job is editing the sample's `package.json` so that it reflects her own information.